**Q: I heard Thomson Reuters tried Claude Cowork with people who aren't developers. Is that accurate?**

It is. Thomson Reuters piloted Claude Cowork with Claude Enterprise across teams that don't typically build software. According to Anthropic's guide "Deploying Claude across your organization," the company saw a pattern during the pilot: non-developers moved further into automation and light prototyping. They did so using documents and data they already worked with every day. The guide presents the case under the heading "Moving judgment up the stack," next to its five-level maturity model for Claude Cowork adoption.